**What goes inside `source` for plain text?**

*Hi all! I've got my article in a Python variable and I want Claude to cite it. I understand there's a document block, but which keys does its `source` need?*

Three keys. For a plain text document in the Claude Messages API, set `"type"` to `"text"`, set `"media_type"` to `"text/plain"`, and put the text itself in `"data"`:

```python
{
    "type": "document",
    "source": {
        "type": "text",
        "media_type": "text/plain",
        "data": "The grass is green. The sky is blue.",
    },
    "citations": {"enabled": True},
}
```

Two different `type` values appear here: the outer block is `"document"` and the inner `source` is `"text"`. Replace the sample string in `"data"` with your variable. The citations feature draws its quotes from the `source` content, which the API splits into sentences, and it reports locations as 0-indexed character ranges.